**The same string in two places: wiring up an MCP server**

The word `github` appears as a name in both objects below, and the repetition is what joins them in a Claude Managed Agents definition. The first object is a member of `mcp_servers`, and the second is a member of `tools`.

```json
{ "type": "url", "name": "github", "url": "https://mcp.example.com/github" }
```

```json
{ "type": "mcp_toolset", "mcp_server_name": "github", "default_config": { "permission_policy": { "type": "auto" } } }
```

Picking `auto` over the `always_ask` default of MCP toolsets allows this outside service to be called with nobody reviewing. The field that points back to the server's `name` is `mcp_server_name`.